**We run node-level DNS on AKS. Will that get in the way of the egress gateway for self-hosted Claude Managed Agents?**

Yes, and both details matter before you install the gateway, the proxy between sandboxes and the internet. Turn off node-level DNS on the sandbox nodes, because a sandbox that can reach it fails its startup checks. On Azure Kubernetes Service (AKS), you must also meet the AKS requirements for `gateway` mode.

A third case applies to any cluster: if network policies of your own allow cluster DNS, exclude the sandboxes from them.

When the cluster is ready, run the install commands from the top directory of the installed release's archive, using OpenSSL 3.0 or later.